# Why a forked session's title ends in `(fork)`

A session whose title ends in `(fork)` matches what the TypeScript Agent SDK (`@anthropic-ai/claude-agent-sdk`) produces when a session is forked without an explicit name. In that case the SDK takes a title derived from the original session and adds the `(fork)` suffix. To choose the fork's name yourself, supply a string in the `options.title` parameter of `forkSession()`.

```typescript
import { forkSession } from "@anthropic-ai/claude-agent-sdk";

// sessionId is the UUID of an existing session
await forkSession(sessionId);                             // derived title, then "(fork)"
await forkSession(sessionId, { title: "Second attempt" }); // your own title
```